Beyond design reviews, findings, gatekeeper items, remediation plans and threat models, five more tools round out what the Pi Security plugin gives Claude. Playbooks have two: `pi_playbook_comment_create` for comments and `pi_playbook_task_query` for tasks. The knowledge base has a single query tool, `pi_knowledgebase_query`, and Markdown report upload is covered by `pi_report_markdown_upload`. The last entry in the plugin's Claude marketplace tool list is `whoami`.